The crowdfunding campaign for a board game has closed, and the agent that wrote backer updates every Friday should never fire again. Before retiring it, the developer wants to know whether the step can be undone.

In Claude Managed Agents (beta), that Friday job is a scheduled deployment, which runs an agent on a cron schedule. ArchiveDeployment ends it for good:

```
POST /v1/deployments/{deployment_id}/archive
anthropic-beta: managed-agents-2026-04-01
```

Archiving is terminal. The schedule stops and the deployment becomes immutable, so its configuration cannot be edited afterward. That fits a finished campaign. If the publisher might reuse the job for an expansion next year, `POST /v1/deployments/{deployment_id}/pause` is the reversible choice: it suppresses scheduled triggers and can be lifted with the matching `unpause` call. The Python and TypeScript SDKs archive through `client.beta.deployments.archive`.